Some product labels list no dose for a very young child, and others say not to use the medicine at all. In those situations Claude Sonnet 5.6, Claude Opus 5.5, Claude Haiku 5.5, Claude Sonnet 4.6, and Claude Haiku 4.5 can be instructed to state that plainly and send the parent to a doctor or pharmacist. Where the label does cover the child, Claude passes on the labeled dose and includes any "ask a doctor" direction. Developers set this up by putting the model's `<medical_guidance>` medication dosing block into the system prompt.